**Am I right that Anthropic's life sciences guide suggests literature synthesis as a good first AI pilot?**

You are. Literature synthesis is among the use cases that The Enterprise AI Transformation Guide for Life Sciences presents as working best for pilot programs, along with scientific documentation and protocol analysis. These appear in "Launch a pilot," the second part of Anthropic's guide. The same part goes beyond project choice: it teaches how to set success metrics before the pilot goes live, and how to design pilots so that they create cross-functional momentum.